**As I understand it, the NextOS connector from Aptus.AI just fetches the legal material, and it's the assistant that does the reasoning. Correct?**

Yes, that is how the Aptus.AI - NextOS listing in the Claude marketplace divides the work: "The connector retrieves and reports; your assistant draws the conclusions." The connector finds the relevant legislation, regulatory documents or court rulings and reports on them, with short quotations and links to the full text on Aptus.AI. Working out what those materials mean for your question falls to the assistant that the connector is attached to. A conclusion in the conversation comes from the assistant, based on what NextOS reported.